**`client_aborted` and `oversize`: both give me empty messages in Compliance API local session transcripts. What does each mean?**

Both are values of `provenance.reason` on a `content_unavailable` message, whose content the Claude Enterprise local session messages endpoint cannot return.

`client_aborted` appears on assistant turns only. The client closed the connection or canceled the request before the response completed, so the response was not captured. Any partial output already streamed to the client is left out too, even if the user saw it.

`oversize` means that a single message exceeded the per-message size bound. The message still takes its place in the transcript, with an empty `content` array.